After fetching the first batch of permission groups from her hospital network's Claude Enterprise organization, a contractor named Adaeze tried to get the second batch by sending the number 2 as the page. She had assumed that pages were numbered.

On the Claude API's List RBAC Groups endpoint, `GET /v1/organizations/rbac_groups`, the optional `page` query parameter is a string that holds a token. Its value is the `next_page` token from the previous response, and sending it retrieves the next page of data. Adaeze copies the token out of the first response and passes it along:

```bash
curl "https://api.anthropic.com/v1/organizations/rbac_groups?page=eyJjdXJzb3IiOiAicmJhY19ncm91cF8wMSJ9" \
    -H 'anthropic-version: 2026-10-21' \
    -H "Authorization: Bearer $ANTHROPIC_API_KEY"
```

Her first request leaves `page` out, since no token exists yet. Only Claude Enterprise organizations can use the RBAC Groups API.